**Q: I'm counting identity tokens issued through the Claude Tag mint broker by counting `ccr_agent_proxy_anthropic_oidc_token_minted` events, and my total looks too high. What's the right method?**

Count the broker's reports by distinct `report_id`. That field is a bare UUID the broker mints once per report, and it is present only on events whose `issuance_path` is `broker_report`. Delivery retries repeat it, so several events sharing one `report_id` are duplicates that collapse to one issuance. Raw counts also include the Claude Code agent proxy's own record of each brokered mint.

In Python, with `activities` holding the `data` entries collected from the Compliance API's `GET /v1/compliance/activities`:

```python
issuances = len({
    a["report_id"]
    for a in activities
    if a.get("type") == "ccr_agent_proxy_anthropic_oidc_token_minted"
    and a["issuance_path"] == "broker_report"
})
```